**Q: My Compliance API call came back 401. Does that mean my key lacks permission for the endpoint?**

No, a permissions problem produces a different status. The Compliance API returns 401 Unauthorized, with `error.type` set to `authentication_error`, when the request carries a Compliance Access Key (`sk-ant-api01-...`) or an Admin API key (`sk-ant-admin01-...`) that does not authenticate. The key is unrecognized, deactivated, or expired.

A key that is valid but has the wrong scopes (the permissions attached to the key) gets 403 Forbidden. A 401 therefore points you at the credential itself, and a scope 403 points you at what the credential may access. Don't retry a 401 unchanged. Re-enable or replace the key, then resend the request.